To find out which add-on makes Claude's answers in Slack so wordy, an engineer at an online tutoring marketplace proposes an experiment: take them out one by one and restore each afterward.

The restore step may fail. The add-ons are plugins in a Claude Tag Bundle, which gives Claude tools in the Slack channels and workspaces that it's attached to. The Claude Tag API can remove a plugin when an update leaves its ID out, but it can't add some removed plugins back. A plugin that's limited to a group of members is one example.

Organizations with restricted changes, which include those that store data outside the US, might be unable to add any plugin back. Before removing anything, she should check whether her organization or the plugin falls into these cases. The API is in beta and serves Claude Enterprise organizations only.